**Q: Some of my preserved-thinking fixes are tested and some are only ideas. How do I label them for reviewers?**

Give every cause its own diff and attach one of three tags. The setting is the Claude API's preserved thinking (on Claude Fable 5.2, for instance), where a break means a conversation lost thinking blocks because earlier content was edited.

- *Applied and measured*: show break share and first-break turn before and after, plus the eval score where an eval exists.
- *Proposed*: state the effect you expect.
- *Needs an eval*: the fix affects model behavior and no eval exists yet. Safety fixes are the exception.

Number the diffs in application order. The production `prefix_mismatch_behavior` value goes last, as a separate, explicitly approved diff.